A recommendation to send a DMCA counter-notice does not by itself start the drafting in Anthropic's ip-legal plugin. The move from triage to counter-notice waits until the triage memo has been reviewed and the choice to counter has been taken deliberately. Once both are true, a `--respond` run that recommended countering chains into `/ip-legal:takedown --counter`. This handoff rule is among the instructions of the takedown skill in the anthropics/claude-for-legal repository.